**`LocalCache\Local\Claude-3p\` before Windows 11**

`Local\Claude-3p\`, under `%LOCALAPPDATA%\Packages\Claude_pzs8sxrjxfjjc\LocalCache\`, can be the application-data directory of MSIX-installed Claude Desktop on third-party (3P) on Windows versions before Windows 11 (build 22000). In Claude Desktop 7.37095.0 or later, on Windows 10 version 21H2 or later and on Windows Server 2022, the app creates `%LOCALAPPDATA%\Claude-3p\` for a user who has no data yet. This doesn't apply to the Microsoft Store package, or when endpoint security software blocks the program that creates the directory. Data already in the `Packages` folder stays there.